An IT administrator serves one Claude Code plugin as a download from a server that needs a short-lived token. To be thorough, she copied the same token settings onto every row of the catalog.

In a `marketplace.json` plugin entry, `headers` and `headersHelper` (a command that prints headers) apply only to `archive` sources. On any other entry they do nothing, and `claude plugin validate` warns: `Plugin "x" sets headers/headersHelper, which only apply to "archive" sources; they have no effect on this entry.` She deletes them from those rows.

The `archive` entry that keeps `headersHelper` has two more checks:

- It must set `"strict": false`, or validation gives the Error `Plugin "x" sets headersHelper but is not "strict": false`.
- Without `source.sha256`, it gets the Warning `Plugin "x" fetches its archive with a headersHelper but sets no sha256 pin`.

She adds both fields to that entry.